`ANTHROPIC_FEDERATION_RULE_ID`, `ANTHROPIC_ORGANIZATION_ID` and the optional `ANTHROPIC_WORKSPACE_ID` configure how `setup init` authenticates through Workload Identity Federation when it provisions an MCP tunnel on Claude Platform (research preview). The command also needs an identity token from exactly one of `ANTHROPIC_IDENTITY_TOKEN_FILE` or `ANTHROPIC_IDENTITY_TOKEN`, so set one and leave the other unset.

```bash
export ANTHROPIC_FEDERATION_RULE_ID=<rule-id>
export ANTHROPIC_ORGANIZATION_ID=<organization-id>
export ANTHROPIC_WORKSPACE_ID=<workspace-id>   # optional
export ANTHROPIC_IDENTITY_TOKEN_FILE=<token-file>
```